After two architecture firms merge, one developer inherits both accounts and must automate the administration of each. The first firm's admins sign in at `platform.claude.com`, and the second firm's admins sign in at `claude.ai`. He wonders whether the same kind of credential suits both.

It doesn't, because the credential follows from where the organization is managed. The first firm has a Claude Console organization. It uses either a Console Admin API key or a token with the `org:admin` scope, and both reach the whole organization. The second firm has a Claude Enterprise organization, which uses an Enterprise Admin API key. That key reaches only what its scopes allow, so a task outside those scopes is closed to it. He therefore plans two credentials, one per organization, and checks that the Enterprise key's scopes cover the jobs his script has to do.